**`bedrock`, `vertex`, `foundry`, `gateway`: the alternatives to the default provider**

`bedrock`, `vertex`, `foundry`, and `gateway` are the four values that take a self-hosted Claude Managed Agents server off the Claude API. They belong to the `inference.provider` setting, which decides where model calls go. The first three are cloud providers: Amazon Bedrock, Claude Models on Google Cloud (Google managed), and Microsoft Foundry. The fourth stands for a model gateway that you run. The remaining value, `anthropic`, is the default, and under it the server calls the Claude API and authenticates with `ANTHROPIC_API_KEY`.

```yaml
inference:
  provider: bedrock
  region: us-east-1
```